# Change Ticket Template: Require Human Approval on a Live Agent

Use this checklist for an agent that already exists in Claude Managed Agents on Amazon Bedrock (beta). The target state is the `always_ask` permission policy, which makes each tool call wait for approval. The value to set is:

```json
{"type": "always_ask"}
```

**Part A: the agent**

- [ ] Read the agent's current definition.
- [ ] Update it, setting the value on the toolset and on every `configs` (C#, Go: `Configs`) entry that shows a different policy.
- [ ] Read the agent a second time and inspect each entry.
- [ ] For any entry still showing another policy, send a further update with the value on that entry.
- [ ] Confirm that both updates carried everything in `tools` (C#, Go: `Tools`) worth keeping. Each one replaces that field.

**Part B: coordinators that list the agent**

A coordinator is an agent of the `coordinator` multiagent type, and it must be updated to name the agent's new version.

- [ ] Include every agent in the list, not only the changed one, because the update replaces the list.
- [ ] Leave `version` (C#, Go: `Version`) in place on the other entries. Without it, an entry moves to that agent's latest version.

**Part C: session start-up code**

- [ ] Find calls that name an older version of the agent.
- [ ] Find calls that override the agent's tools.

The update reaches neither kind of new session, so both need a fix where the session is started.

**Part D: sessions already open**

- [ ] Archive each existing session of the agent or of a coordinator listing it, and start replacements.